A language tutor wants Claude to build a practice page that listens while a learner reads a sentence aloud. Her school runs Claude Desktop on 3P, the third-party deployment, so she asks its administrator what must be allowed.

The answer is `artifactsDeviceAccessEnabled`, a boolean key named "Allow artifacts to use devices" and available since version 20.3155.0. It lets artifacts ask each person for camera or microphone access. In a browser, an artifact can also ask for motion access. On a device, the key covers live artifacts (interactive pages such as hers), which can use the camera and microphone.

Before setting it to `true`, the administrator should know where a recording can go: an artifact can save what it captures, send it to Claude, or send it to other people who have the artifact open.